Priya is a junior product manager at an online furniture retailer, and she has been asked to write up the requirements for a new returns flow and then cut them into pieces small enough for engineers to pick up. She worries about ignoring what shoppers have said or duplicating work that is already planned.

Her company keeps its product data in Craft.io, a product management platform whose integration for Claude includes a capability called specs. The Craft.io listing in the Claude marketplace says this capability drafts PRDs (product requirements documents) and breaks them into user stories, the smaller pieces of work Priya needs. It does so, in the listing's words, "with full awareness of your feedback, OKRs, and existing work items." OKRs are objectives and key results. The feedback speaks to her first worry, and the existing work items speak to her second.